**Can I pass a list to `tag_session()`? I need each session to have both a status and a category.**

No. Session tags in the Claude Agent SDK for Python (v0.1.51 or later) are single values, not lists. You have two ways to track more than one axis. The first is to encode both into one string, such as `"review:urgent"`, and parse it when you read it back:

```python
from claude_agent_sdk import list_sessions, tag_session

tag_session(session_id, "review:urgent", directory=DEMO_DIR)  # DEMO_DIR: project directory

for s in list_sessions(directory=DEMO_DIR):
    if s.tag and ":" in s.tag:
        first, second = s.tag.split(":", 1)
```

The second is to keep richer state in your own database, keyed on `session_id`.